Conversations with real people are the main source of the evidence a founder needs in order to finish the research phase of a startup. The evidence is qualitative, it has to show that real people have a real problem the founder is solving, and it has to be in place before construction of the solution begins. Anthropic's Founder's Playbook calls this state problem-solution fit and makes it the condition for exiting the Idea stage.